Approval prompts in Hana's event-planning app arrive late, and sometimes they never appear. Her code waits until the agent reports that it is idle and only then checks which tool calls need an answer.

That signal is unreliable for this purpose in Managed Agents sessions on Amazon Bedrock (beta). A `session.status_idle` event's `stop_reason.event_ids` field can list the id of a tool use event that awaits a confirmation or a custom tool result. However, the idle event can come much later, or never.

Hana takes the id from the tool use event itself. An `agent.tool_use`, `agent.mcp_tool_use` or `agent.custom_tool_use` event with `evaluated_permission` `ask` supplies the `tool_use_id` for a `user.tool_confirmation` event. An `agent.custom_tool_use` event supplies the `custom_tool_use_id` for a `user.custom_tool_result` event. All these types can be listed with `GET /anthropic/v1/sessions/{session_id}/events`.